The Admin role in a Claude Console organization is required to switch a Sign in with Claude (beta) app to RS256, the fix for a library or service that can't verify ES256. An admin follows these steps:

1. Open the app from the OAuth apps page at https://platform.claude.com/customers/oauth-apps.
2. Go to the **Settings** tab.
3. Set **ID token signing algorithm** to **RS256**.
4. Click **Save changes**.